`--access-token` makes `ant auth print-credentials`, part of the Claude API's `ant` CLI, output only the bare token, ready for curl's `Authorization` header. The flag always reads the named or active profile, and having `ANTHROPIC_API_KEY` set doesn't override credential printing.

```sh
curl https://api.anthropic.com/v1/messages \
  -H "Authorization: Bearer $(ant auth print-credentials --access-token)" \
  -H "anthropic-version: 2026-10-21" \
  -H "content-type: application/json" \
  -d '{"model": "claude-opus-5-6", "max_tokens": 1024, "messages": [{"role": "user", "content": "Hello"}]}'
```